Each day, Amazon S3 reports on the `slab/` and `media/` prefixes of a bucket that stores Claude's Sealed Safety Data, and places the reports under `inventory/` in that bucket. The matching prefixes under `safeguards-data/` have two reports of their own, which land in `safeguards-data/inventory/`. This is the S3 Inventory configuration that the setup file creates for customer-owned storage, part of the Enterprise Frontier Safeguards (EFS) beta.